A Java service that drafts maintenance notes for an airline's ground crew copies every configured secret onto its Claude client builder. One environment defines both a key and a token, and there the service now dies during startup with a message naming the two.

The Java SDK v3 (API version `2026-10-21`) allows one credential per client: `apiKey`, `authToken` or `configurationProvider`. This holds for the `AnthropicOkHttpClient`, `AnthropicOkHttpClientAsync` and `AnthropicBackend` builders. With two set on one builder, `build()` throws an `IllegalStateException` that names them. In v2, a key and a token were both sent.

```java
AnthropicClient client = AnthropicOkHttpClient.builder()
    .authToken(authToken)
    .build();
```

`null` or an empty `Optional` does not count as set, so the service can keep both setter calls if at most one of them receives a value.